# True or false: how workflow runs end once you have interrupted the agent

Each statement concerns Claude Managed Agents (beta) and dynamic workflow runs, the multi-phase jobs that an agent starts and that threads in its session carry out. Assume the client has just sent `user.interrupt`.

**"The event stream will tell me whether my runs paused."**
False. The runs might pause or keep running, and their events might not show the difference.

**"A paused run can wait as long as I like."**
False. Its lifetime might continue to pass during the pause, so it can end with `timeout_error`.

**"Stopping a run is something I ask the agent to do."**
True. Send a `user.message` such as "Please stop your runs." A run stopped this way ends with `result.type: "stopped"`.

**"A session that hit its budget will still take that stop request."**
False. As long as the session is `idle` with `budget_reached`, a `user.message` returns 400. Raise or remove the budget and then send the request. A request to continue the runs has the same precondition.

**"A run that finishes after the interrupt still reports its end."**
True. It sends `workflow_run.status_ended`.

**"So the agent will pick up the result and summarize it."**
Not reliably. The turn that the agent takes on a run's ending notice might not come after an interrupt. A client that needs the outcome has two options: send a `user.message`, or read the run's `result` directly.